**Will the ai-governance-legal plugin watch for new regulations by itself and run the gap analysis when something drops?**

It won't do that alone. Gap analysis in the AI Governance plugin from Anthropic's claude-for-legal repository is manual, which means you point it at a regulation or a guidance document yourself. The command takes the regulation as its argument:

```
/ai-governance-legal:reg-gap-analysis [regulation]
```

The skill then compares the new regulation or guidance with your current state and produces a remediation plan. For automated monitoring, the plugin's README says to pair it with a separate plugin, `regulatory-legal`, if that plugin is installed.